**Headers and return value when archiving a federation rule**

Q: I'm writing a thin wrapper around the Claude API call that archives federation rules. Which Anthropic headers must I send, and what comes back?

A: The Archive Federation Rule endpoint accepts two Anthropic headers, and both are optional. `anthropic-version` is a string, such as `2026-10-21`, and `anthropic-beta` is an array of `AnthropicBeta` values. You still need authentication, which is an OAuth access token with the `org:admin` scope; Admin API keys are refused. A successful call to `POST /v1/organizations/federation_rules/{federation_rule_id}/archive` answers with HTTP 200 and a `BetaFederationRule` object, the authorization rule that binds an external OIDC identity to Anthropic. Your wrapper should parse the response body as that object.